**Q: My replies from Claude Fable 5.2 are only a few paragraphs, so can I keep `max_tokens` small at `high` effort?**

Don't size it from the visible reply alone. On Claude Fable 5.2 and Claude Mythos 5.2, `max_tokens` is a hard limit on total output, and total output means thinking plus response text. Adaptive thinking is always on for Claude Fable 5.2, so the reasoning draws from the same allowance as the answer you display.

Effort, the setting that determines how many tokens the model spends, raises that demand as it goes up. At `high` and above (`high`, `xhigh`, `max`), set a large `max_tokens` so there's room for both the thinking and the paragraphs you expect back.